A construction-software team wants to try things out with a throwaway bucket, then delete the connection and swap in the real one when their internal estimating tool goes live.

That plan doesn't suit Enterprise Frontier Safeguards (EFS, in beta) on Claude Models on Google Cloud (Anthropic managed). As soon as a workspace uses your bucket, the bucket is tied to that organization and you can't delete its storage destination. Treat the tie as permanent, and select the bucket you intend to keep from the start.

Two situations call for your Anthropic account team before you act. If you want to move to another bucket, ask them first. If the Claude Console refuses the bucket you selected, contact them before connecting a different one, instead of trying replacements yourself.